You can reach Claude Code from the CLI, from VS Code, from JetBrains, from Desktop, or through claude.ai, and one shared engine sits behind all of these entry points. The term for such an access point is a surface. Two related products fall into another category: Slack and the Chrome extension are classed as integrations, because they connect to a surface and are not surfaces themselves.